**Troubleshooting Claude for Word: the add-in won't run, won't work with a file, or lacks a model**

Claude for Word is the Claude add-in for Microsoft Word, part of Claude for M365. Match your symptom to a cause below.

*The add-in does not run at all.* Check the Word version. It does not run on Word 2016 or 2019 under a perpetual or volume license, on Word for iPad, or on Word for Android. Microsoft 365 builds older than Version 2205 on Windows or version 16.61 on Mac are also unsupported. On Mac, macOS 13.3 or later is required; on an earlier macOS, use Word on the web in a current browser.

*The file ends in `.doc`.* Legacy `.doc` files are not supported. Save the file as `.docx` first.

*Claude will not work with a document or upload an attachment.* On Enterprise plans, an organization can block Microsoft Purview sensitivity labels in Claude. With blocking on, Claude does not work with a document that carries a blocked label and does not upload an attached file that carries one. A document whose label Claude cannot read is refused as well.

*A model from Claude.ai is missing.* Claude for M365 offers a curated subset of Claude models chosen for Office tasks, so its list can be shorter. Your organization's model access settings apply too, and a model shows up only when your role permits it. If the add-in connects through Amazon Bedrock, Google Cloud Vertex AI, Microsoft Foundry, or an LLM gateway, the list comes from that platform and your admin's configuration, not from Claude.ai model access settings.